While sketching a whiteboard diagram for her team, a solutions architect named Dana gets stuck. Her application has its own server, and she cannot decide where to draw the piece that reaches out for document tools, or which way the arrows point.

The architecture of the MCP chatbot project in the Claude Academy course "Claude with Google Cloud's Vertex AI" answers both questions. The application's own server holds the MCP client, the component that handles user interactions and communicates with Claude. The MCP server, whose tools read and update documents, is separate. Communication between the MCP client and the MCP server runs in both directions.

Dana therefore draws the MCP client inside her server's box, places the MCP server in a box of its own, and joins the two with a double-headed arrow.